A deployment name identifies a Claude model instance in Microsoft Foundry, and it is the value that API requests send as `model`. By default it matches the model ID, such as `claude-opus-5-6`. In the Foundry portal you can create deployments under other names to manage different configurations, versions or rate limits. With Anthropic's Python SDK, a custom name is used like this:

```python
import os
from anthropic import AnthropicFoundry

client = AnthropicFoundry(
    api_key=os.environ.get("ANTHROPIC_FOUNDRY_API_KEY"),
    resource="example-resource",
)

message = client.messages.create(
    model="my-claude-deployment",
    max_tokens=1024,
    messages=[{"role": "user", "content": "Hello!"}],
)
```

The name cannot be changed after the deployment is created.